# Glossary for signing in with Claude

These terms come up when an app lets people log in with their Claude account. Signing in with Claude is a Beta Service, so its endpoints, parameters, and behavior can change.

**Authentication method (`amr`).** An ID token claim that says how the person signed in to Claude, as an array with one value. The value `otp` covers an emailed sign-in link, a sign-in code, or an organization invite link. The value `fed` covers Google, Apple, Microsoft, or single sign-on. In any other case the claim is absent. Its companion, `auth_time`, records when the person last authenticated to Claude.

**Key set.** The signing keys published at the discovery document's `jwks_uri`: P-256 elliptic curve keys for ES256 and RSA keys for RS256. Each key carries a `kid` and an `alg`. An ID token's header repeats the `kid` and `alg` of the key that signed it, and the app selects the key by those two values.

**Pairwise subject (`sub`).** The identifier of a Claude account within one OAuth app. It stays stable in that app and differs in every other app, including others built by the same developer. Handle it as an opaque, case-sensitive string of up to 255 ASCII characters, and never parse it.

**Relay address.** An Apple address on `privaterelay.appleid.com` or `private.icloud.com`. The `email` claim holds whatever address is on the person's Claude account, which can be one of these. Mail sent to it might not arrive, so ask the person for a contact address.

**Rotation.** The replacement of the `refresh_token` on every refresh. The old token stops working with no grace period. Sending it again after a response has replaced it might also end the app's newest tokens, which is why refreshes go out one at a time.